**What `ant apply` does for a Claude Managed Agents project**

*I saw `ant apply` mentioned next to Managed Agents. Our service is Go and already has the SDK. What would a CLI add?*

It takes over creating and updating your agents and environments. Anthropic recommends defining both as files under version control and syncing them with `ant apply`, a command of the `ant` CLI.

That divides the work into two parts. The control plane, meaning create and update operations on agents and environments, belongs to the CLI. The data plane, meaning sessions, belongs to your Go code, which calls `client.Beta.Sessions.New` with the agent ID you stored. Your service then has no reason to call `client.Beta.Agents.New` while serving traffic. In-code creation is still available when you must provision programmatically.